A backend engineer has a language-model prototype that works in demos and is looking for written guidance from people who have put such systems into production. One candidate is "12-Factor Agents: Patterns of reliable LLM applications," which Dexter Horthy of HumanLayer published in April 2025. Anthropic's November 2025 article on Y Combinator startups reported that the guide went viral. It synthesized the HumanLayer team's experience building production agent systems and highlighted best practices for context engineering, then an emerging discipline. The guide followed HumanLayer's conversations through Q1 2025 with dozens of engineering teams building AI agents, which convinced the company that the field needed shared patterns and principles rather than only a better API.